# How to set up the claude-quickstarts Docker sandbox demo by hand

These steps run the self-hosted Docker demo in Anthropic's claude-quickstarts repository, from the directory `managed-agents/self-hosted-sandboxes/docker`.

**1. Install the prerequisites.** You need Docker, `jq`, and the `ant` CLI 2.0 or later (`brew install anthropics/tap/ant`). Authenticate by running `ant auth login` once, or by exporting `ANTHROPIC_API_KEY` in your shell.

**2. Create the resources (one time).**

```sh
ant apply .
cp .env.example .env
```

`ant apply` takes the agent from `agents/sandbox-demo.md`, where the frontmatter holds the configuration and the prose is the system prompt, and the environment from `environments/self-hosted.yaml`. It displays a plan, creates both after you approve, and records their IDs in `claude-lock.json`.

**3. Add the environment key (one time).** In the Console, open Environments, select the new environment, go to Keys and mint a key. Put it in `.env` after `ANTHROPIC_ENVIRONMENT_KEY=`.

**4. Start the sandbox side** with `./start.sh` and leave it running.

**5. Create a session.** Any other terminal or machine with the same `claude-lock.json` will do. The lockfile lists each ID under the file that declared the resource:

```sh
agent=$(jq -r '.resources["./agents/sandbox-demo.md"].id' claude-lock.json)
environment=$(jq -r '.resources["./environments/self-hosted.yaml"].id' claude-lock.json)
ant beta:sessions create --agent "$agent" --environment-id "$environment" \
  --initial-event '{type: user.message, content: [{type: text, text: "Which tools do you have? Try each one."}]}'
```

The `--initial-event` flag carries the session's first user message.